Customers of a moving company sometimes change their minds mid-chat and ask about an overseas shipment instead of a local move. The quote assistant, built on `claude-sonnet-5-5` with the Messages API, reacts by rewriting its opening instructions and swapping its tool list, and each switch throws away the prompt cache.

Claude Platform has a paired answer. Mid-conversation system messages change instructions, and mid-conversation tool changes alter which tools are offered. Both leave the cached prefix (the unchanged start of the prompt) valid, and both work the same way: append a `role: "system"` message to `messages` and leave the top-level `system` and `tools` fields alone. New instructions go in as text. Tools are offered with `tool_addition` blocks and withdrawn with `tool_removal` blocks. System messages are stable. Tool changes are in beta and need a header such as `inline-tools-2026-09-15`.